**Where a `curl` command from Claude goes**

A support engineer at a payments startup watches Claude run `curl` in the support channel to check `status.example.com`. He wants to know what decides whether that call succeeds, so that he can control it.

In Claude Tag, the request goes through Agent Proxy, which is Claude Tag's network layer. Agent Proxy compares the request with domain entries, the rules in a Claude Tag Bundle that name hosts and carry an allow or block action. An allow entry that matches the request lets it through. A block entry that matches refuses it.

To let the check pass, he adds an allow entry for `status.example.com` to a Bundle attached to the support channel. To refuse it, he adds a block entry instead. Both are created through the Claude Tag API, which is in beta and available to Claude Enterprise organizations only.